The volunteer coordinator at a food bank, Tomás, already keeps a database of people in Fibery. He now wants to organize weekly shifts, tie them to those existing records, and have the result appear where his team works instead of arriving as a plan he must build by hand.

The component for this is `fibery-architect`, one of two included in the Fibery plugin for Claude. Its marketplace listing says it designs and builds a ready-to-run Fibery Space for any process, directly in the connected workspace. The work covers things such as databases and fields, links to existing databases, and workflows, so linking shifts to his database of people falls within what it does. The listing also says `fibery-architect` can change a Space the team already runs. Tomás adds the plugin from claude.com with "Add to Claude" and describes how the volunteer program works.